**What the Announcements category of anthropics/claude-ai-mcp sends**

The Announcements category in the Discussions of anthropics/claude-ai-mcp, the GitHub hub for Model Context Protocol (MCP) integration in Claude.ai, notifies its subscribers of five kinds of news:

- protocol changes, with SSE deprecation and Streamable HTTP updates as the listed cases
- session behavior changes
- new MCP capabilities
- breaking changes and deprecations
- security updates